A senior attorney at a retailer carries her negotiating judgment in her head: what she asks for first, what she will settle for, and what needs escalating. She wants a format for writing it down that an AI reviewer can follow.

The example `legal.local.md` playbook in Anthropic's Legal Productivity Plugin (GitHub repository anthropics/knowledge-work-plugins) offers one. Each clause gets a standard or preferred position, in most cases an acceptable range or alternative, and an escalation trigger. The template's liability entry shows all three:

```markdown
### Limitation of Liability
- Standard position: Mutual cap at 12 months of fees paid/payable
- Acceptable range: 6-24 months of fees
- Escalation trigger: Uncapped liability, consequential damages inclusion
```

These values are examples for her to adapt. Governing Law uses "Preferred" in place of "Standard position", and IP Ownership lists no acceptable alternative. The defaults reflect U.S. positions and must be customized for other legal systems.